Migma, a plugin for running email marketing from Claude, includes features for deliverability and for legal compliance. Its deliverability checks help emails stay out of spam. Its consent and unsubscribe tools help users follow email laws such as CAN-SPAM and GDPR. Migma's Claude marketplace listing describes both features as help toward those goals.